The head of customer success at a subscription business has a folder of recaps, one per call, stretching back several weeks. Each is accurate, yet none tells him which complaints keep recurring or what his team should do next.

That gap is what tl;dv addressed with Claude, according to the Claude case study on the meeting intelligence platform. Instead of simple summaries, tl;dv's customers received customized reports that identified trends across weeks' worth of meetings at once and provided concrete recommendations. The case study credits Claude's advanced analysis capabilities for letting tl;dv draw deeper, more actionable insights from meeting data. It says this depth of analysis turned tl;dv from a basic transcription service into an indispensable business intelligence tool.